**Document Format Preference in the Small Business Plugin**

Anthropic's Small Business plugin, published in the GitHub repository anthropics/knowledge-work-plugins, lets a business owner choose once how finished documents are delivered. The rules are in `small-business/shared/document-format.md`, and they apply across the plugin to skills that hand the owner a document meant to leave the conversation. A proposal, a job post and a hiring packet are the examples the file gives. Dashboards, call sheets and anything else that is read once and acted on inside chat fall outside its scope; the delivery rule in `shared/artifact-style.md` already covers those, and the format file leaves them unchanged.

The choice is made during `smb-onboard`, the plugin's onboarding skill, as a multiple-choice question. The answer is saved in the Cowork session memory directory, on the `Output preference` line of a block headed `## Business context`. That block's format is defined in `skills/smb-onboard/reference/onboard-checklist.md`.

Six values can be stored, each matching one option the owner sees:

1. `visual artifacts`: a styled page in the conversation, that is, an HTML artifact.
2. `docx`: Word documents.
3. `md`: plain markdown or text files.
4. `notion`: Notion pages.
5. `canva`: Canva Docs.
6. `best for skill`: "whichever fits the moment."

The last value behaves exactly like having no preference. When nothing is stored, or when the owner picked "whichever fits the moment," every governed skill renders the document as a house-style HTML artifact and produces nothing else. The one condition that changes this outcome is a specific downstream mechanism, meaning a later step or destination, that requires a real file whatever the preference says.